Empty braces after a type name are intentional in some Go code for Claude Managed Agents, because setting the pointer is what selects the option. A session gets async tools from `OfEnabled: &anthropic.BetaManagedAgentsSessionAsyncToolsEnabledParams{}` in its `AsyncTools` field. An agent's toolset gets the `auto` permission policy from `OfAuto: &anthropic.BetaManagedAgentsAutoPolicyParam{}` in `PermissionPolicy`, which needs Go SDK 1.72.0 or newer. Since `auto` lets tool calls wait for approval, an unwatched run replies `deny`, and a blanket `allow` is ruled out.